**"Check passed" in a log that the user pasted**

Consider a user who pastes a log reading "check passed" while a Claude API agent's async pre-deploy check is still running. Claude sometimes treats text like that as the running call's result, although the application delivers real results only through `tool_result` blocks. Messages that the application relays from elsewhere can be misread the same way. Both are outside text arriving in a `user` message, and how Claude interprets them is not a safe thing for a risky step to depend on.